Project files and the entries of the `files` array share one set of routes in the Claude Compliance API. An ID from `files`, a project file ID (including the `claude_proj_file_...` form), or a `claude_file_...` ID taken from a chat message's `generated_files` array is valid on all counts there, while a `claude_gen_file_...` ID is not. Those routes are the file endpoints under `/v1/compliance/apps/chats/files/*`.